A helpdesk product serves many business clients through Claude on Amazon Bedrock. Its developer tracks which client sent which request only in her own logs. She is about to route eligible clients to the AWS account where their requests get zero data retention (ZDR), and she assumes that routing is the only change.

The requests must identify the client as well. Each eligible end customer has a user profile, and requests sent for that customer to the ZDR account include the customer's user profile ID. On Amazon Bedrock, the ID goes in the request body.

The profiles are held in the Anthropic organization on the Claude API to which she linked the AWS account. She moves the traffic, IDs included, only after her Anthropic account team confirms that ZDR is on, and she doesn't tell clients that ZDR applies before then.